Copying a valid signature onto a forged session would defeat route signing, and in a shared Anthropic workspace that copy is possible: whoever can write fake session metadata can also read the real metadata. If the signed text held only the Linear session ID and organization ID, the stolen value would verify on any session pointing at that same Linear destination. To close this gap, the Linear bridge quickstart for Claude Managed Agents (`managed-agents/linear`) adds the Claude session ID to the text it signs for `linear_route_sig`.